To tell whether someone joined or left an organization from Anthropic's Compliance API activity feed (`GET /v1/compliance/activities`), check which role field is null in the role-update entry. A user who was added has null in `previous_role`, while a user who was removed has null in `current_role`. Both fields belong to the `claude_user_role_updated` activity. This fragment signals a removal:

```json
{
  "type": "claude_user_role_updated",
  "current_role": null
}
```